One module path per project is the rule when Go code uses Anthropic's SDK with Claude Models on Google Cloud (Anthropic managed): combining `/v2` imports with bare-path imports fails to compile. A codebase that already imports the bare path, at v1.83.0 or newer, stays consistent by writing:

```go
import "github.com/anthropics/anthropic-sdk-go/googlecloud"
```

A codebase that ran `go get github.com/anthropics/anthropic-sdk-go/v2` writes this instead:

```go
import "github.com/anthropics/anthropic-sdk-go/v2/googlecloud"
```

Either line brings in the beta `googlecloud` package.